**data-consolidate: pulling Infor M3 in slices**

According to the data-consolidate skill in Claude for Manufacturing, a search in Infor M3, one of the two ERP systems the skill reads, stops at about 30 rows without saying so. The skill therefore pulls M3 data in slices and keeps going until one slice returns fewer rows. The procedure follows the plugin's `shared/erp-connectors.md` file.